A computer science lecturer wants to sketch on the whiteboard how a team of AI agents divides up a software job and who reports to whom.

Anthropic's 2026 Agentic Coding Trends Report describes a multi-agent hierarchical architecture that she can draw as a chain. At the top, a developer directs an orchestrator agent. The orchestrator has four duties: task decomposition, work distribution, result synthesis and quality control. Below it sit four specialists. Specialist A covers architecture and design, Specialist B implementation and coding, Specialist C testing and validation, and Specialist D review and docs. The specialists work in parallel, and each has its own dedicated context, labelled Context 1 through 4 in the report's diagram. The orchestrator then synthesizes their results into a single integrated output.